**Reference card: cloud Cowork sessions in the Compliance API**

*Scope.* This card covers Cowork sessions that run in the cloud for a Claude Enterprise organization. The Compliance API calls these remote sessions, in contrast to local sessions on users' machines. Coverage of Cowork sessions is stable rather than beta.

*Scheduled runs.* When a Cowork scheduled task runs in the cloud, the run is listed as a remote session. Its owner matches the task's owner, and `scheduled_task_id` on the session points to the task responsible for starting it.

*Where each kind of content is found in the transcript:*

| Content | Location |
| --- | --- |
| User prompts | `text` blocks |
| Assistant responses | Text output only |
| File names | Tool-call inputs and outputs |
| File contents | Tool-call inputs and outputs, text only |
| Artifacts | Inside tool-call inputs |
| Skills | Skill content appears in the transcript |
| Images and other non-text blocks | Omitted |
| Thinking blocks | Not included |

*Size limits.* Since files and artifacts travel through tool calls, the tool-call truncation affects them. Each `tool_use` input and each `text` entry of a `tool_result` is limited to 10,000 bytes unless a larger size, up to about 1 MiB each, is requested.

*Contrast with Cowork on a user's machine.* A local transcript also carries file names, text that Claude reads through tools, and artifact content in tool calls. Skills differ: local transcripts show skill content when the client sends it as message content, and it is not distinguished from other user text.